An operations lead at a small staffing agency is comparing add-ons for the team's Claude setup. Before recommending one for electronic signatures, he wants a quick sense of its size: how many separate things it offers, and how they divide up.

For the SignWell plugin in the Claude marketplace, a Model Context Protocol (MCP) server for SignWell's e-signature workflows, the count is 14 tools. Their name prefixes sort them into three groups. Six begin with `document_`, such as `document_create` and `document_list`. Another six begin with `template_`, such as `template_create` and `template_delete`. The last two begin with `file_`: `file_store` and `file_validate_text_tags`. His summary for the team can therefore read six document tools, six template tools and two file tools, which matches the listing's description of a server that creates, sends, tracks and manages documents and templates.